A construction-estimating product has a slow pricing lookup. Claude's script calls it, and the developer's server always replies before the `expires_at` time shown on the paused response. Even so, the script sometimes fails with a `TimeoutError`.

He is watching the wrong clock. In programmatic tool calling on the Claude API, Claude's code runs in a code execution container (version `code_execution_20260120` or later) and waits for the client's tool result. That pending call times out after about 4 minutes and raises `TimeoutError` inside the code. Timing begins when the code makes the call, which is before the paused response reaches the client, so the client has less than the full period.

The container's `expires_at` timestamp falls after the call has timed out, so it isn't the deadline. He caps his lookup well under 4 minutes and stops scheduling around `expires_at`.